Most features of a knitting-pattern assistant use Claude Sonnet 4.6, but its stitch-glossary tool still runs on a model from before the 4.6 generation. After a location field was added to every Claude API call, the glossary alone began returning 400 errors.

The field is `inference_geo`, which sets where inference runs. Claude 4.6 and later models support it. Earlier models don't, and any request to them that includes the parameter returns a 400 error. The fix is to leave `inference_geo` out of the glossary's requests, or to move that tool to a Claude 4.6 or later model.

Billing for the older model stays at standard pricing, with no 1.1x US-only multiplier. If the organization once used the legacy global routing opt-out and had its workspace migrated to the new geo controls, that migration left legacy model pricing unaffected.